**The old release ran fine without a key, so why does it want one now?**

*I added an encryption key while upgrading self-hosted Claude Managed Agents on Docker Compose. Rolling back gives me `no encryption key is configured`.*

Once you've added a key during the upgrade, the old release needs it too. A server that has a key also can't use unencrypted secrets, so you must encrypt any that remain:

1. Copy the `CMA_STORE__CREDENTIALS_ENCRYPTION_KEY` line from the new `.env` into the old `.env`.
2. Run `docker compose down` in the old Compose directory.
3. In the new Compose directory, run the commands below.
4. Redeploy the old release.

```bash
docker compose up --build -d cma-server
docker compose exec cma-server sh -ec '
  case "$(uname -m)" in x86_64) plat=linux_amd64 ;; aarch64) plat=linux_arm64 ;; esac
  exec "/opt/cma-server/bin/$plat/cma-server" reseal -config /etc/cma-server/config.yaml'
```